**Questions and answers: what the Cloudflare connector lets a Claude user do**

*Can it change a Cloudflare account, or does it only look things up?*
It can do both. The Cloudflare connector for Claude supports searching the Cloudflare API and docs, and it also lets a user read, create, update or delete resources in their Cloudflare accounts.

*Which resources are covered?*
The connector's marketplace listing on claude.com names Workers, DNS, R2, D1, KV and Zero Trust, and it adds that more are covered beyond these six.

*Is there a way to see a Worker visually?*
Yes. Interactive apps are included with the connector, and drawing a diagram of the user's Worker is one of the two things that the listing says they do.

*What about data held in D1?*
Querying is the other function of the interactive apps. A user can run queries against their own D1 databases.

*How many tools does the connector have, and what are they called?*
There are eight, listed in this order:

```
docs
search
execute
whoami
submit_feedback
workers_diagram
d1_studio
d1_raw
```

*Do any tool names refer to a specific Cloudflare product?*
Three of them do. The name `workers_diagram` refers to Workers, while `d1_studio` and `d1_raw` both begin with `d1`. Workers and D1 are the same two products that the interactive apps address. The remaining five names, `docs`, `search`, `execute`, `whoami` and `submit_feedback`, mention no particular product.